**Resource IDs on `anthropic.agents.create` and `anthropic.environments.create` spans**

`anthropic.agents.create` and `anthropic.environments.create` are OpenTelemetry CLIENT spans that the Claude SDK emits when it creates Claude Managed Agents resources. Resource-creating calls put the new ID on their span: the first carries `gen_ai.agent.id` and the second carries `anthropic.environment.id`. With those attributes you can find the request that created any resource. The SDK's tracing is in beta, and span names and attributes can change between versions.